**Q: I train colleagues on AI tools and want a short checklist. What are the typical ways a model's knowledge goes wrong?**

Claude Academy's AI Capabilities and Limitations course names four characteristic knowledge failures of an AI model:

1. **Staleness.** Knowledge is frozen at the knowledge cutoff date, so it can be out of date on things that changed afterward.
2. **Uneven coverage.** The model is well-stocked on topics that were frequent and consistent in training data, and thin on rare, niche, or local ones.
3. **Inherited bias.** What the model treats as "default" or "normal" is carried over from its training data.
4. **Source amnesia.** The model is unable to attribute where its knowledge came from.

Web search, retrieval, and tool use are the product features that address the knowledge limitation.